**Any concrete before-and-after example of GC AI speeding up contract review?**

Anthropic's case study on GC AI, the Claude-powered platform for in-house lawyers, gives one in a quote attributed to Co-founder and CEO Cecilia Ziniti. It concerns a legal team supporting a global sales organization that closes deals across dozens of countries. Before GC AI, one NDA redline cycle (marking up proposed edits to a non-disclosure agreement) "could take half a day between research, markup, and internal review." Running contracts through GC AI with the team's playbook loaded, attorneys get a first-pass redline with cited reasoning in minutes. The team reportedly absorbed a 30% increase in deal volume without adding costs to the legal team.